A school's timetable assistant, written in PHP, began as the program from the Claude docs tutorial "Build an async tool loop". One morning a teacher mistypes a room code, the quick room lookup throws, and the whole process exits while a slow timetable solver is still working.

Async tools on the Claude Messages API let an application answer a slow call right away with `status: "running"` and deliver the outcome later, so a crashed loop abandons the calls that are still running. The remedy is to catch errors from your own tools. When a quick tool fails, or a slow tool can't start, answer that call with a `failed` result and keep looping. Anthropic's sample Python async tool loop does this. The tutorial's programs leave the step to you for your own tools, so the PHP developer adds it around both the lookup and the solver's start.